Where should a developer start reading when a ski-resort concierge bot reports `model_binding_mismatch`? Her first instinct is to audit the serializer that stores chat history, suspecting that it mangles earlier messages.

The serializer is the wrong lead. Under preserved thinking on Claude Platform, `model_binding_mismatch` comes from the model check, which asks whether the model receiving a request can read thinking blocks produced by an earlier model. The `model` field is not part of the recorded conversation, so changing it is no history edit.

The useful places to look are code that picks a model ID per turn, and any fallback or router logic. In this bot, an overload handler quietly retries on a different Claude model. When writing up the finding, describe it as reasoning lost by routing, since the history itself was sent intact.